`ANTHROPIC_AWS_API_KEY` is the environment variable that supplies an API key to Claude Platform on AWS, as an alternative to SigV4 signing. You can instead pass the key when creating the SDK client. The option is `api_key` in Python, `apiKey` in TypeScript and PHP, `APIKey` in Go, `.apiKey()` in Java, `AwsClientOptions.ApiKey` in C#, and `Auth::ApiKey` in Rust. A Python client with a placeholder key looks like this:

```python
from anthropic import AnthropicAWS

client = AnthropicAWS(api_key="YOUR_API_KEY", aws_region="us-west-2")
```